Chidi, a tech lead, keeps patching streaming problems between Claude Code and his company's gateway to Amazon Bedrock. The gateway team tells him that it deliberately converts Bedrock's binary stream into server-sent events, and that it also accepts requests in Anthropic's Messages API format. Chidi's setup still has `CLAUDE_CODE_USE_BEDROCK=1`.

His connection mode no longer matches what the gateway offers. A gateway that converts the stream to server-sent events is no longer serving the Amazon Bedrock API. Because this one accepts Anthropic Messages API requests, Chidi connects to it as an LLM gateway, a central service that routes model traffic, using `ANTHROPIC_BASE_URL` instead of `CLAUDE_CODE_USE_BEDROCK`. He removes the Bedrock variable and sets, in Bash or Zsh:

```bash
export ANTHROPIC_BASE_URL=https://your-gateway.example.com
```

This route depends on Messages API support. To stay on the Bedrock API, the gateway must forward the body and `Content-Type` header unmodified.